### Attributing Access Transparency records

*First week on our EFS platform team. I'm told to tag each Access Transparency record with a customer. Where are the records, and what if I can't tag one?*

They're in your own organization's Compliance API Activity Feed. For a platform offering Anthropic's Enterprise Frontier Safeguards (EFS), these records go there and not directly to customers.

Tag each one in this order:

1. Read the record's `user_profile_id`, which identifies the customer.
2. If it has none, take `resource_details.id`, which is the message ID, and match it against your platform's log of message IDs.

Some records may have neither field. Such a record doesn't name a customer, so leave it untagged.